Amateur astronomers upload hundreds of exposures to a stacking service, then wait in a frozen chat while its agent processes them. The backend reaches Claude on Amazon Bedrock (bedrock-runtime) through Converse.

Async tools on the Messages API would free the chat, because the application can answer the stacking call with a `tool_result` block whose `status` is `"running"` and deliver the outcome afterward. On bedrock-runtime, though, the feature works through InvokeModel only, so these requests have to move off Converse. It also isn't available in AWS GovCloud.

The developer then picks from the 13 models that bedrock-runtime lists: Claude Fable 5.2, 5.1 and 5; Claude Mythos 5.2 and 5.1; Claude Opus 5.6, 5.5, 5 and 4.8; Claude Sonnet 5.6, 5.5 and 5; and Claude Haiku 5.5. The requests also declare the wait tool in `tools`.